Before recommending a slide tool to her department, a corporate trainer wants to know whether it only produces a whole deck or also lets her work on single slides and on the overall look.

The tool list of Pitch, a presentation plugin in the Claude marketplace, answers her. Six of its tools concern building and editing presentations:

- `create-presentation`
- `create-presentation-with-variables`
- `add-slide-from-template`
- `compose-slide`
- `delete-slide`
- `create-theme`

The first two are named for whole presentations, the next three for slides, and the last for themes. They fit with what Pitch's listing says of the plugin: it creates whatever a user describes in the style of the user's template, or it fills in variables from the user's data for precise results.